**The consolidated dataset**

The consolidated dataset is the main output of the `data-consolidate` skill in Anthropic's Claude for Manufacturing plugin. It is one queryable workbook that follows `../../shared/contracts/consolidated-dataset.md`, with one tab per input entity. The tabs include `inventory`, which holds on-hand by part and location rather than a single total on `parts`; `ncrs`, where an export of nonconformance records (NCRs) was read; and `routings` and `operation_actuals`, where those sources exist. XLSX is the v1 writer and not a commitment, since the shape of the dataset is the contract.